Every Friday, Carlos wants a sales summary page waiting for him when he arrives at his bike shop. His scheduled job used to pause and ask permission before publishing the page, so he found a question where he expected a report.

The job is a routine, which runs on a schedule or through Run now, and the page is an artifact. Claude Code 2.1.292 (October 6, 2026) changed scheduled and Run now routine runs to publish a new artifact that only the user can see without asking for approval. One exception remained: artifacts that request connectors or other access still ask. Carlos gets his summary unattended if it stays private to him and requests no such access. For installs with telemetry disabled, publishing new private artifacts without asking arrived in 2.1.295 (October 8, 2026).